`search-ads-get-started` is the setup skill in Windsor.ai for Search Ads, a Claude marketplace plugin made by Windsor.ai. Its stated aim is to set up the plugin and get the user to a first answer. It covers signing in to the Windsor.ai search ads MCP (Model Context Protocol) server and connecting or reconnecting Google Ads, Microsoft Ads (Bing Ads) or Yahoo! JAPAN Ads accounts.